**`POST /api/ds/query` in Grafana**

`POST /api/ds/query` runs datasource queries in Grafana. The grafana-api skill reference in Anthropic's claude-tag-plugins repository shows a body with `from`, `to` and a `queries` array:

```json
{
  "from": "1700000000000",         // ms epoch, string or int. Relative like "now-1h" also works.
  "to": "now",
  "queries": [
    { "refId": "A", "datasource": {"uid": "<uid>"}, "intervalMs": 30000, "maxDataPoints": 500,
      ... per-datasource fields ... }
  ]
}
```

Times are a millisecond epoch, as string or int, or a relative value. Multiple queries with different `refId`s run in one call.